`call_pickup_group_member` is the resource behind Zoom Phone's granular OAuth scopes for the membership of a call pickup group. The granular scopes reference in the partner-built Zoom plugin (anthropics/knowledge-work-plugins) assigns it three endpoints: "List call pickup group members" uses the `read` action, "Add members to a call pickup group" uses `write`, and "Remove members from call pickup group" uses `delete`. Each scope exists with `:admin` and with `:master`. The `:master` versions look like this:

```
phone:read:call_pickup_group_member:master
phone:write:call_pickup_group_member:master
phone:delete:call_pickup_group_member:master
```